Two school counselors are comparing notes. One works in the Hampton Roads region of Virginia, the other in Colorado, and both have students whose parents serve in the military. The Colorado counselor asks whether a Claude tool her colleague mentioned would be of any use so far from Virginia.

The tool is the Military and Veteran Family Assistant connector, which gives Claude a reviewed list of programs for military and veteran families. It is currently in pilot. Its local resources are for the Hampton Roads region of Virginia, and it also includes programs that work from anywhere. The Virginia counselor's families can therefore find both nearby resources and programs open regardless of location. For the Colorado counselor's families, the programs that work from anywhere are the relevant part, since the local resources in the pilot cover Hampton Roads.